A revenue operations analyst is reviewing how Claude pulls account data from Common Room. He wants to know how it learns which fields his team's workspace has and how much it requests for a narrow question.

The account-research skill in the Common Room plugin uses two calls. Claude first calls commonroom_get_catalog to learn which Organization properties this particular workspace has, an Organization being the record for a company. It then calls commonroom_list_objects with only the `properties` that the question needs.

The request therefore changes with the question. "What does RoomieAI say about them?" asks for `researchResults` alone, and "Who owns this account?" asks for `profiles` and the owner `cf_*` field. A full account overview requests the whole property set plus separate contact and activity queries.